The "Prompting best practices" page holds Anthropic's full coverage of prompting techniques for Claude. Its range runs from clarity and examples through XML structuring, role prompting and thinking to prompt chaining. Anthropic treats it as the living reference on how to prompt engineer and names it as the place to start. A developer who wants to learn any one of these techniques, or survey all of them, can go to this single page.